Take a job that consumes 3 million input tokens and produces 2 million output tokens. At $4 USD per MTok (million tokens) of input and $20 USD per MTok of output, it costs $52 USD. At $2 USD and $10 USD, the same token counts cost $26 USD. The higher rates were the launch prices of Claude Opus 5.6 on December 21, 2026, and the lower rates were those of Claude Sonnet 5.6, launched that same day.